**Q: Our error dashboard shows zero failures, yet a few users report that Claude declined their request. How can both be true?**

Both can hold because of how classifier refusals work on Claude Platform. Some Claude models have safety classifiers that can decline a request. When that happens, the decline is returned as a normal response. It is not an error, so monitoring that counts only API errors will never register it.

To track these cases, your code has to examine the responses that succeed and not just the calls that fail. Keep in mind that classifier refusals apply to some models, not all of them, so check which models your affected traffic uses.